Before approving a new tool for the finance team, an IT administrator wants to know exactly what it contains and which outside address it reaches. The request on his desk is for the Middesk plugin for Claude.

The plugin's marketplace listing on claude.com spells out three parts under "What's included." The first is a connector named Middesk, which connects to mcp.middesk.com, the address of Middesk's hosted MCP server. The other two are components named lookup and verify. Lookup finds businesses in the user's Middesk account and reports on them, while verify runs a Middesk verification from start to finish. In his approval note he can record one connector pointed at mcp.middesk.com plus the lookup and verify components.